A test run may finish its fake deploy before the release note draft has been written, although the draft was requested while the tool was running. This can happen with async tools in Claude Managed Agents (beta): a fast tool may beat the reply to a follow-up, and a `claude-opus-5-6` agent's messages vary in order and wording from one run to the next. To give the draft room to arrive earlier, create a new session and slow down the Python stand-in tool by changing `time.sleep(2)` to `time.sleep(60)`.